**Q: We just created a skills repo for Claude Tag and I'm staring at an empty folder. What kind of thing is supposed to go in here?**

Fill it with knowledge that is reusable across teams. A skill is a set of instructions that teaches Claude a tool or a process, and skills in the repository reach every channel under the scope they're attached to. Three kinds of content fit:

- How to call a specific API correctly.
- A runbook that any team would reuse.
- Tool-specific gotchas, such as auth headers, pagination and rate limits.

Details that matter to only one channel, like its preferred output format, go in Claude Tag's channel memory instead.